**Adding an outside name to the incident contact list**

The incident contact list at a ski-rental booking assistant names only internal staff. When the company's cloud bucket starts rejecting writes from its AI provider, the list offers nobody else to call.

For a workspace using Enterprise Frontier Safeguards (EFS, in beta), the Anthropic account team belongs on that list, to be told as soon as a write failure is noticed. The reason is data loss. EFS writes Sealed Safety Data (prompts, responses, and model reasoning, encrypted in Anthropic's format) to the customer's bucket. Anthropic retries failed writes for a limited time, then deletes whatever never arrived. It doesn't reroute that data to Anthropic-managed storage. This holds for Amazon S3 and for Google Cloud Storage, so the notification step goes at the top of the runbook for either bucket type.